**How do I let a model actually do something through MCP?**

*Feeding it text is fine, but I want it to perform an action or go look something up. What's the piece for that called?*

You want Tools. In the Model Context Protocol (MCP) specification, version 2026-07-28, Tools are executable functions, provided by an MCP server, that allow language models to perform actions or retrieve information. Both of your needs fall within that definition, since it covers doing things as well as fetching things. Tools are one of three server primitives, the building blocks for adding context to models. The others are Prompts, which are pre-defined templates or instructions, and Resources, which are structured data or content for additional context.